**All our outbound traffic goes through a forward proxy. What does it have to permit for a Claude Enterprise MCP tunnel client? We see a 403.**

For `HTTP 403 Forbidden` in the tunnel client's log, go through each restriction that your organization uses:

- **WebSocket upgrades:** The forward proxy must allow them.
- **Tenant Restrictions:** If the forward proxy has a Tenant Restrictions list, include the tunnel's organization in it.
- **IP allowlist:** If your egress address is missing from it, ask an Owner (Owner or Primary Owner) to add the address.

The first two are changes on the forward proxy, and the third needs an Owner. Skip token rotation, because a new token doesn't help with this error.